**Decision guide: choosing a history scheme for a Claude agent with preserved thinking**

On Claude models with preserved thinking (for example Opus 5.5 and later, or Claude Fable 5.2), editing content already sent invalidates the thinking after the edit. An append-only form reaches the same goal without changing anything earlier. Choose by need.

**The conversation is getting too long.** Reach first for the Claude API's server-side compaction or context editing. A threshold compaction block resets the check for `messages` only; changes to `system` or `tools` are still caught afterward.

**Compaction must happen in your own code.** Send one user-message summary plus the new turn, with nothing older replayed. This simple compaction leaves no thinking to be checked.

**You want background compaction, or a summary plus recent turns kept verbatim.** The on-demand compaction beta, `compact-2026-09-04`, has an append-only form for both. It covers particular models and platforms, so confirm availability before designing around it. On the client, a verbatim tail means stripping `thinking` and `redacted_thinking` from the kept turns, a loss that a rolling keep-last-N scheme repeats each time it compacts.

**The tool set changes during a session.** The `inline-tools-2026-09-15` beta offers an append-only form for three cases: tools learned mid-session, a changed definition under the same tool name, and connectors that re-list their tools. Check platform availability here as well.

Treat either beta's form as one more scheme to measure on your own conversations. The useful measure is per conversation: whether it broke, and at which turn.